After a chat file is deleted through the Claude Compliance API with DELETE `/v1/compliance/apps/chats/files/{claude_file_id}`, code that needs the removed file's ID should read it from `claude_file_id`. The `id` field always matches it but is deprecated. Confirmation of the deletion comes in an optional `type` field whose constant default is "claude_file_deleted". Together these fields make up the `FileDeleteResponse` object.